A Claude Team or Enterprise organization can give members its own plugin or skill without publishing it. Anything an Owner adds in **Organization settings** remains private to that organization. The next step after adding is choosing the availability that members get, and you do that where the new item is listed: on the **Plugins** page or, in the **Plugins & skills** layout, on the **Inventory** tab.